# Questions and answers about the `anthropic_beta_agent` Terraform data source

`anthropic_beta_agent` is the data source in the public beta Anthropic Terraform provider that retrieves a Claude Managed Agents agent.

**Must `managed-agents-2026-04-01` be listed in `betas`?**
No. That value is always sent in the `anthropic-beta` header. The data source's optional `betas` argument, a List of String, adds further values on top of it and on top of the `betas` configured on the provider.

**How can a configuration tell when the agent was created or last updated?**
It reads `created_at` and `updated_at`. Both are timestamps in RFC 3339 format.

**What shows that an agent has been archived?**
`archived_at` gives the time of archiving. For an agent that is not archived, it is null.

**Where is the model recorded?**
Look in the `model` attribute, which holds the model identifier and configuration. Its `id` field names the model that powers the agent, and three more read-only fields accompany it: `effort`, `inference_geo` and `speed`.

**Which values can `model.speed` have?**
There are two inference speed modes. "standard" is the default. "fast" generates output tokens significantly faster and comes at premium pricing.

**Does `fast` work with every model?**
It does not. Only some models support `fast`, and an invalid combination is rejected at create time.

**How would an output report the model and its speed?**

```hcl
variable "agent_id" {
  type = string
}

data "anthropic_beta_agent" "example" {
  agent_id = var.agent_id
}

output "model_id" {
  value = data.anthropic_beta_agent.example.model.id
}

output "model_speed" {
  value = data.anthropic_beta_agent.example.model.speed
}
```